**Q: First plugin here! How will people know what to put in the config file?**

Give them a template in your plugin's README. The plugin-settings skill (plugin-dev plugin, anthropics/claude-plugins-official) recommends a "Configuration" heading that tells users to create `.claude/my-plugin.local.md` in their project, followed by sample contents. That file is the per-project settings file for a Claude Code plugin, with YAML fields on top and markdown below. The skill's template contents are:

```markdown
---
enabled: true
mode: standard
max_retries: 3
---

# Plugin Configuration

Your settings are active.
```

Below the template, the skill's README example adds this note: "After creating or editing, restart Claude Code for changes to take effect."